**Forced `tool_choice` on Claude Fable 5.2**

`tool_choice` set to `any` or `tool` is forced tool choice in the Messages API. Claude Opus 5 accepts both values, while Claude Fable 5.2 answers either with a 400 error. There are two replacements: `auto` combined with an explicit instruction and tools marked `strict: true`, or JSON outputs. An organization with customer-managed encryption keys can't use strict tool use or JSON outputs on Claude Fable 5.2. It keeps `auto` and the instruction, and validates the tool input in its own code.